The Finaloop plugin for Claude connects 1,000+ sources, according to its Claude marketplace listing. Named examples are Shopify, Amazon, Stripe, Meta and Google, along with banks, payroll and inventory. The listing presents these connections as the basis for letting users run their business from a Claude conversation, working on what it calls accrual-grade accounting data.